`cost_optimization/assets/policy_manual.md` is a sample data file in Anthropic's GitHub repository anthropics/claude-cookbooks. It contains a made-up internal auto claims adjudication manual for "Acme Insurance", a fictional company, and it sits as an asset in the cookbook's `cost_optimization` folder. The document is titled "Acme Insurance — Auto Claims Adjudication Manual (Internal)" and carries the document ID CLM-ADJ-2024.3. Its rules, codes, deadlines and thresholds are illustrative content and do not describe real insurance policy.